When an eval transcript from a Claude-powered app shows the model guessing at an answer or searching for information, and the needed fact was never available to it, further content iteration is the correct fix. Filling in missing material is exactly the work that the hill-climbing loop of analyzing failures, applying a change and rerunning is designed to do. In a root-cause categorization of remaining failures, such a case goes in the artifact gap bucket.